"Write our annual report" is all that Tomas, a program director at a food bank, has typed into Claude so far. He senses that it is too thin but is unsure what to add.

An effective prompt for an impact report in Claude covers five things:

- **Role and organization:** who is writing and what the nonprofit does.
- **Audience:** for example the board, major donors and foundation funders.
- **Data:** what is being uploaded, such as enrollment, attendance, volunteer hours and a financial summary.
- **Sections:** executive summary, data visualizations, narrative sections, demographics, financial overview and next year's goals.
- **Design and tone:** the quality and voice wanted.

Tomas can open with "I'm the Program Director at a food bank," name his readers, list his files and sections, and then ask for a board-ready design with a tone that is confident yet authentic and mission-focused.